The Idea stage challenges named in Anthropic's Founder's Playbook are three: mistaking building for validating, premature scaling, and loss of objectivity. The playbook says that the Idea stage, a startup's initial research and validation phase, is where the most consequential mistakes are made. It also says that the majority of the challenges in this phase involve moving faster than the founder's understanding justifies.